**Moving through several pages of vault credentials**

Reading beyond the first page of a vault's credentials on the Claude API takes more than one request to the beta List Credentials endpoint. The first request carries no pagination value and gets the first page. Its response includes a token in the `next_page` field, for example `page_MjAyNS0wNS0xNFQwMDowMDowMFo=`. The caller copies that token into the following request, where it belongs in the optional query parameter called `page`.

```
GET /v1/vaults/{vault_id}/credentials
GET /v1/vaults/{vault_id}/credentials?page={next_page}
```